The consent screen in Claude Models on Google Cloud (Anthropic managed) is Google's request that you allow the Claude Console, and it might appear when you open that console. Its reach ends there: API and SDK calls made from your own code aren't subject to it. Some people never meet it even in the browser, because signing in with Workforce Identity Federation brings up no such screen.